# Command hooks and HTTP hooks in Claude Code, compared

Claude Code can run a hook as a shell command or call it as an HTTP endpoint. A command hook reads event JSON on stdin, and an HTTP hook gets it as the POST request body. Their replies differ too.

| Intent or outcome | Command hook | HTTP hook |
| :- | :- | :- |
| Success, nothing to say | Exit 0, no output | 2xx, empty body |
| Structured decision | Exit 0, JSON object on stdout | 2xx, JSON object body |
| Deny a `PermissionRequest` | `decision` object, as exit 2 isn't read as a decision | 2xx with JSON decision fields |

Both kinds share one JSON output schema. For an HTTP hook, each of these is a non-blocking error:

* a 2xx JSON object body that fails schema validation
* any other 2xx body, such as plain text, which Claude Code also keeps out of Claude's context
* a non-2xx status
* a connection failure

A timeout cancels the hook.

"Non-blocking" means the action goes ahead, unless the hook is one whose failure blocks the action. An error status from your server is therefore not a block by default. Setting `"onFailure": "block"` on the hook (Claude Code v2.1.295 or later) blocks the action when the request fails or returns a non-2xx status. A failure then does what exit code 2 does on that event, except on `PermissionRequest`, where it denies the request. The field has no effect on `Stop`, `SubagentStop`, `TaskCompleted`, and `TeammateIdle` hooks.

Events with their own failure contract, such as `WorktreeCreate`, are exempt from the HTTP results above.